**Q: I'm building a little health panel for MCP servers in my TypeScript Agent SDK app. What information do I get per server?**

The `McpServerStatus` type holds it. Every server has a `name` and a `status` with one of five values. The remaining fields are optional, including a `tools` list in which only `name` is required for each entry:

```typescript
type McpServerStatus = {
  name: string;
  status: "connected" | "failed" | "needs-auth" | "pending" | "disabled";
  serverInfo?: { name: string; version: string };
  error?: string;
  config?: McpServerStatusConfig;
  scope?: string;
  source?: string;
  tools?: {
    name: string;
    description?: string;
    annotations?: { readOnly?: boolean; destructive?: boolean; openWorld?: boolean };
    _meta?: Record<string, unknown>;
  }[];
};
```

`McpServerStatusConfig` is the union of all MCP server transport types. `source` requires Agent SDK v0.3.274 or later, and `_meta` requires v0.3.280 or later.